# Decision guide: should an MCP server use the Logging feature?

Logging in the Model Context Protocol (MCP) lets a server send structured log notifications to its client. Each one holds a severity level, arbitrary JSON-serializable data and an optional logger name, and the client sets the verbosity per request in `_meta`. Since protocol version `2026-07-28` the feature has been deprecated, under SEP-2577, and that status decides most cases.

**You are building a new implementation.** New implementations SHOULD NOT adopt Logging. The two alternatives below are the ones the specification names as migration targets.

**You maintain an implementation that already uses Logging.** Existing implementations SHOULD migrate, and the destination depends on the situation:

| Situation | Migration target |
| - | - |
| The implementation uses a stdio transport | Log to `stderr` |
| The implementation needs structured observability | OpenTelemetry |

**You need to know how much time there is.** Deprecation does not remove the feature at once. Under MCP's feature lifecycle policy, Logging stays in the specification for a minimum of twelve months after the `2026-07-28` revision's release. After that period it is eligible for removal. The twelve months are a lower bound on its remaining life and do not fix a removal date.

**Your server keeps emitting log notifications until it migrates.** The protocol's rules still apply in the meantime. In particular, a server that emits log message notifications MUST declare the `logging` capability as `{"capabilities": {"logging": {}}}`.